An application running on `claude-haiku-5-5` or `claude-haiku-4-5-20251001` can request JSON constrained to a schema. So can one that uses `claude-mythos-5-2`, `claude-mythos-5-1`, `claude-mythos-5` or `claude-mythos-preview`, and the same holds for `claude-fable-5-2`, `claude-fable-5-1` and `claude-fable-5`. These are the Haiku, Mythos and Fable entries among the models that work with Claude structured outputs.